**Unstructured Foundation: a briefing on the marketplace plugin**

Unstructured Foundation is a plugin listed in the Claude marketplace on claude.com, at the address claude.com/marketplace/plugins/unstructured-foundation. Its listing states the purpose in one sentence: "Connect sources and search processed documents with Unstructured Foundation." The plugin therefore covers two activities. A user connects sources, and a user searches documents that have been processed.

The plugin delivers its functions through MCP, the Model Context Protocol. According to the listing, it provides MCP access to four capabilities, named in this order:

1. Source setup
2. Processing status
3. Document search
4. Document retrieval

These four can be read against the two activities in the purpose statement. Source setup corresponds to connecting sources, and document search corresponds to searching processed documents. The remaining two go beyond that opening sentence. Processing status concerns the state of processing, and document retrieval appears as its own item, separate from search.

A reader who needs to summarize Unstructured Foundation accurately can keep three points together. It is a plugin in the Claude marketplace, its stated purpose is connecting sources and searching processed documents, and its MCP access spans setup, status, search and retrieval.